A scheduled deployment is the cron-based Claude Managed Agents primitive that the launch-your-agent skill sets up for recurring work. Its settings live in `deployment.json`, it is created with `POST /v1/deployments`, and the skill tests it with a manual `/run`. It is one of three answers to the question of when an agent runs. The other two are an on-demand session and a run triggered by the founder's app.